**Do I have to pick one permission level for all the built-in tools in Claude Managed Agents? I'd like shell commands gated, no web access, and the rest mostly hands-off.**

You can mix them. In the agent's `tools` array, the built-in toolset takes a `default_config` that applies to all its tools and a `configs` list of per-tool overrides:

```json
{
  "type": "agent_toolset_20260401",
  "default_config": { "permission_policy": { "type": "auto" } },
  "configs": [
    { "name": "bash", "permission_policy": { "type": "always_ask" } },
    { "name": "web_fetch", "enabled": false },
    { "name": "web_search", "enabled": false }
  ]
}
```

By default this uses `auto`, where the server evaluates each call. `bash` is overridden to `always_ask`, so it waits for your approval, and both web tools are turned off.